**Recording faces, fixtures and machine classes in claude-for-manufacturing**

Which faces of a part are reached, under what fixture note and on which class of machine is recorded entry by entry in a claude-for-manufacturing geometry estimate, through `faces`, `fixture_note` and `machine_class`, numbered by `setup_seq`. If the Plant context includes `### Machining data`, the machine class comes from there; if `### Machining data` is absent, the class as named is used. The contract marks this list as one that degrades instead of requiring it, and calls it `setups`.